Settings that a user chooses in a Zoom App before a meeting are held in state by the app's main client instance, so the separate meeting instance has to ask for them. It does so by calling `connect()`, waiting for `onConnect` to fire and sending `postMessage('getSettings')`. On receiving that message, the main client instance replies with the stored settings, which the meeting instance picks up in `onMessage` and applies to the meeting. The partner-built Zoom plugin (Anthropic's knowledge-work-plugins repository) calls this Zoom Apps SDK exchange the Pre-Meeting Setup pattern.